**When the analyst is the bottleneck**

Tomás is the only analyst at a subscription meal company. The analytics tables sit in Snowflake, and colleagues message him in Slack all week with questions he answers by writing a query, exporting the rows and making a graph by hand.

His team is the audience for Claude Tag's data-question use case. It is meant for teams that answer questions from a data warehouse, meaning the database where analytics tables live, like BigQuery or Snowflake. Claude Tag turns a question asked in Slack into a query and a chart. A colleague posts the question to `@Claude` in the channel where the metrics get discussed, and the chart arrives in that thread with a short answer. For this to work, the channel needs a data warehouse connection, which runs the queries behind each chart.